# Before and after: replacing numbered item fields with a list

A first attempt at an invoice model often hard-codes the rows. This Python draft was meant for structured outputs, the Claude API feature in which Claude's response follows a JSON schema sent in the request.

**Before**

```python
class Invoice(BaseModel):
    invoice_number: str
    item_1: str
    item_2: str
```

The draft has room for exactly two items and holds each one as a single string, so quantity and price are not separate fields.

**After**

```python
import anthropic
from pydantic import BaseModel


class LineItem(BaseModel):
    description: str
    quantity: float
    unit_price: float


class Invoice(BaseModel):
    invoice_number: str
    date: str
    total_amount: float
    line_items: list[LineItem]
    customer_name: str


client = anthropic.Anthropic()
invoice_text = """
Invoice #12345
Date: 2024-01-15
Customer: Acme Corp
2 widgets at $150.00 each
1 setup fee at $200.00
Total: $500.00
"""

response = client.messages.parse(
    model="claude-opus-5-6",
    max_tokens=4096,
    output_format=Invoice,
    messages=[
        {"role": "user", "content": f"Extract invoice data from: {invoice_text}"}
    ],
)

print(response.parsed_output)
```

Three things changed. First, a single record became its own `BaseModel`, `LineItem`, with a text `description` and floating-point `quantity` and `unit_price`. Second, the parent refers to it once, as `line_items: list[LineItem]`, which replaces the numbered fields. Third, `Invoice` grew to five fields, adding `date` as a plain string, `total_amount` as a float and `customer_name` as a string beside `invoice_number` and the list.

The call to the Anthropic Python SDK stays short. After `anthropic.Anthropic()` creates the client, `client.messages.parse()` receives the model `claude-opus-5-6`, a `max_tokens` value of 4096, the user message and `output_format=Invoice`. `LineItem` is not passed separately, since `output_format` takes the parent class alone. The last line prints the extracted data from `response.parsed_output`.